A freight-quoting assistant sells to logistics firms, and one of them, told that its Claude requests won't be retained, writes back: "Does that also apply to the record you set up to identify our company?" The developer has to draft the reply.

That record is a user profile, whose ID travels on the customer's requests. The arrangement being offered is zero data retention (ZDR) for end customers, meaning the businesses that use the vendor's product. ZDR stops short of the user profiles themselves, so the honest answer is no.

The reply should separate the two things. On the models that the vendor's terms cover, an eligible end customer's requests get ZDR and an ineligible one's get standard retention. The profile sits outside ZDR in either case, and Anthropic describes separately what a profile contains and how it is used.